A user who gets a new computer and wants to keep their chats, tasks and projects has to carry that data across, because in Claude Desktop on third-party (3P) conversations and settings live on the device. One route is an export to a zip file followed by an import; the other is a folder copy made by an administrator, which brings over more. Neither route crosses platforms, so a Mac's data goes to a Mac, and the same holds for Windows and Linux. The move leaves the old machine's data in place, and the user should hold on to that machine until everything is done.